Before every request, a sailing-weather assistant rewrites its instructions to include the current tide table, and it adds or removes tools as the sailor moves between screens. Earlier replies, reasoning included, are resent exactly as received, so the developer assumes nothing else matters.

On Claude models with preserved thinking, more does. There, a thinking block (Claude's reasoning plus its encrypted `signature`) is also tied to the system prompt, the tools and the messages that come before it. Leaving the block itself untouched is only part of the picture, because the Claude API's prefix checks on thinking blocks define which changes to that earlier material count.

The developer should first confirm whether the chosen model has preserved thinking. If it does, the steady design keeps the system prompt, tool list and earlier messages fixed, and puts fresh tide data in the newest user message.